# Design Note: Wrapping Claude API Service Account Creation in an Internal Tool

This note covers a small tool that calls `POST /v1/organizations/service_accounts`, the beta Claude API endpoint for creating a service account, and records the result.

**What the record represents.** A service account is purely an identity, made of a name and an organization. Authorization sits on the workload identity federation rules that reference the account. The tool therefore treats creation as the step that establishes the identity and leaves authorization questions to those rules.

**Recording purpose.** The request's `description` parameter holds free text, such as a sentence on what the workload does. It can be omitted or sent as null. The tool's input form stops at 2000 characters, which is the maximum length that the parameter allows.

**What comes back.** Success returns a `BetaServiceAccount` object. This sample 200 body shows its fields, with sample values:

```json
{
  "id": "svac_01SDCCSbTxrXDpWc1phhtcfK",
  "archived_at": "2019-12-27T18:11:19.117Z",
  "archived_by_actor_id": "archived_by_actor_id",
  "created_at": "2024-10-30T23:58:27.427722Z",
  "created_by_actor_id": "created_by_actor_id",
  "description": "description",
  "name": "ci-deploy-bot",
  "organization_role": "admin",
  "type": "service_account",
  "updated_at": "2024-10-30T23:58:27.427722Z",
  "updated_by_actor_id": "updated_by_actor_id"
}
```

The tool stores `id`, `name` and `organization_role`, and it displays the created, updated and archived timestamps next to their actor IDs.

**Failure handling.** Any general HTTP error of the Claude API can occur. In addition, the endpoint can answer with status 403 and the code `sandbox_egress_restricted`. Because that code is the value of `error.details.error_code` in the response body, the tool parses the body on failure and shows the code to the operator together with the status.